**Q: HPC cluster worked fine from the standalone Claude Science app. Do I keep it in Claude, and is SSH the only option?**

The connection doesn't move with your projects; you set up remote compute, such as an HPC cluster or a lab machine for GPU and other large jobs, again in Claude. That's possible on Pro, Max and Ultra. On Team and Enterprise it's possible where the feature is available and your admin allows it.

SSH is one of two routes. Claude Science in Claude now connects over HTTPS using remote control, which is the recommended method, or over SSH. Organizations with HIPAA compliance can't use remote control and have their own steps for SSH.